# Trace: two report jobs running at once with Claude API async tools

This trace follows an agent on a model that supports async tools, with the wait tool (`wait_20261101`) declared in `tools`.

**Step 1.** Claude calls the custom tool `build_report` twice. The application answers both with running results, which are results marked `"status": "running"`:

```json
{ "type": "tool_result", "tool_use_id": "toolu_01", "content": "Started job 7. The report is still building.", "status": "running" }
```

The other call, `toolu_02`, gets job 8. Both texts are brief and contain no figures or outside text, because content that reads like a final outcome can make Claude consider the call finished.

**Step 2.** Claude calls `wait` and `read_file` in one response. A single message answers all calls of a response, so holding the wait call (leaving it unanswered for a while) would delay the file. The application replies at once, with `No news. The wait ended after 0 seconds.` for the wait call. A server tool call or MCP connector call with no result would also rule out holding.

**Step 3.** The next response has `stop_reason` of `tool_use` and one block:

```json
{ "type": "tool_use", "id": "toolu_05", "name": "wait", "input": { "timeout_seconds": 120 } }
```

The application holds it until job 8 finishes, then sends an ordinary answer and the late result together:

```json
{
  "role": "user",
  "content": [
    { "type": "tool_result", "tool_use_id": "toolu_05", "content": "A result arrived." },
    { "type": "tool_result", "tool_use_id": "toolu_02", "content": "Job 8: report built, 42 pages." }
  ]
}
```

Repeating the job ID can help Claude match output to the right call. The wording of the wait answers is Anthropic's recommendation, which the API doesn't check. A wait answered with no late result and nothing left running would read `No call is running.`